**How to save a git sign-in for a Claude Code `/ship` or `/steward` watch**

A watch is Claude's continuing work on your pull request after `/ship` or `/steward`. If git needs a sign-in for the remote during a watch and can't ask you for it, the session shows `terminal prompts disabled` or `Cannot prompt because user interactivity has been disabled`. The remedy is to store a sign-in that git can use without asking. Open a second terminal in your checkout, then pick the case that matches your message and host.

**`terminal prompts disabled` on GitHub.** Run:

```shell
gh auth setup-git
```

Git then uses your `gh` sign-in, and it does so for all your repositories on GitHub.

**`Cannot prompt because user interactivity has been disabled`.** Git already has a credential helper in this case. Run this command and sign in when git asks:

```shell
git push --dry-run --no-verify origin HEAD
```

**`terminal prompts disabled` on a host other than GitHub.**

1. Check for a credential helper:

   ```shell
   git config credential.helper
   ```

2. If the output is empty or reads `cache`, follow `git help credentials` to set up a helper that keeps your sign-in. Be aware that git's `store` helper writes the sign-in to disk unencrypted.
3. Run `git push --dry-run --no-verify origin HEAD` and sign in at git's prompt.

**Restart the watch.** Running `gh auth setup-git` ends the watch, and so does setting up a helper. Return to the Claude Code prompt, type `/steward`, and repeat any `+botname` or base branch that you named before.